A results page for a Claude app's eval hillclimb (rounds of changes scored by an eval), written in addition to `report.html`, is complete without two features. One waits for a user's request: it displays transcripts next to each other. The other is a plot, which when present is confined to the things tried in each round and keeps them in round order. These optional pieces are the side-by-side transcript view and the chart.